**Q: One of my skill's files shows "too large to preview" in Cowork. Does that mean Claude can't read it and I need to shrink it?**

No, the file is still usable. That label comes from Cowork's in-app skill viewer, which previews individual files up to 1 MB. Anything bigger stays in the file list and is marked "too large to preview", but it remains available to Claude at runtime.

A skill is a set of reusable instructions that teaches Claude a workflow, and a 3 MB file inside one, for instance, would get that label while Claude can still use it. The 1 MB figure limits what you can view in the app, so you don't have to shrink the file for Claude's sake.